A freelance developer has built a phone app for a local bakery with Expo. She wants her assistant to help through the whole life of the app: writing it, checking that it works, shipping it, and watching it after release. She would rather not juggle a separate tool for each stage.

The Expo connector, listed on the Claude marketplace, covers that range. Its listing describes it as a way to "Develop, Verify, Deploy, and Monitor mobile apps, and the software around them, with Expo." The last phrase matters, because the stated scope includes the software around the app as well as the app itself.

To get it, she opens the Expo listing on the Claude marketplace and chooses the "Add to Claude" option. The listed key features are devices, builds and submissions, CI/CD workflows, observability, store feedback and documentation.